Order matters when a slow tool's output reaches Claude after the call's first answer. With async tools in the Claude Messages API, that output travels as a late result: a further `tool_result` block for a call whose first result had `status: "running"`. Every such block has to lead, and text, images or any other content has to trail it. A request arranged the other way gets back a 400 `invalid_request_error`, and its message includes `` `tool_result` blocks must come before other content ``.